`allowed_hosts` and `path_prefixes` entries on a Bundle credential are validated by the Claude Tag API (beta, Claude Enterprise only), which refuses these:

* An IP address, a name with no dot, a host with a scheme or port, or `*` alone
* A `*.` entry covering hosts of unrelated owners, such as `*.com` or `*.github.io`
* A host that no credential can reach, such as one of Anthropic's own
* A host or wildcard overlapping a block entry for port 443 in any of your Bundles, even for only some methods or paths
* A path prefix that is `/` alone or doesn't start with `/`